**Same chart, two clusters. Our GKE one shows no standby pods and our generic Kubernetes one shows two. Did we misconfigure something?**

Both clusters are behaving as designed. The `cma-sandboxes` Helm chart for self-hosted Claude Managed Agents (beta) has a warm pool, meaning pods that are kept ready for new sessions. The setting is `sandbox.warmPoolSize`, and its default is two pods, which explains the pair on your generic cluster.

Google Kubernetes Engine (GKE) is the exception. The chart doesn't keep ready pods there, so an empty pool on GKE isn't a fault in your values file. The default of two applies on the other clusters that the chart runs on, such as Amazon EKS.